A graduate student only wanted to stop Claude Code from pushing to his thesis repository. On his Windows laptop, which has Git Bash installed, he blocked the whole shell with a bare `Bash` deny entry, and the session now starts with no shell tool, because denying Bash there also turns off the PowerShell tool.

A scoped deny rule fits his need: it blocks particular commands instead of the whole tool. In the same settings file or flag, he replaces the bare `Bash` entry with:

```text
Bash(git push *)
```

Claude then keeps the Bash tool. The PowerShell tool does not come on with this change. It stays off until he also sets `CLAUDE_CODE_USE_POWERSHELL_TOOL=1` or adds a scoped `PowerShell` permission rule.